**Q: What counts as "one plain email address"? My self-hosted Claude Managed Agents server rejects `Ops Alerts <alerts@example.com>`, and that format works in my other tools.**

The display name is the problem. When the server log of a self-hosted Managed Agents server contains `must be one plain email address`, the value has to take the form `local@domain`, with no name attached.

```text
Rejected: Ops Alerts <alerts@example.com>
Fixed:    alerts@example.com
```

Drop `Ops Alerts` and the angle brackets so that only the address remains. This is a settings error, so restart the server after the edit. The `check-mail` command also shows mail settings errors, which gives you a second place to look besides the log.